One shared Go function builds every Claude request for a property listing writer. It takes a boolean: true attaches a reasoning budget, false switches reasoning off. Pointed at Claude Opus 5.5, both branches fail with a 400 error.

Thinking, Claude's internal reasoning, is always on for Claude Opus 5.5, Claude Opus 5.6 and Claude Sonnet 5.6. In the Anthropic Go SDK these models reject `OfDisabled` at every effort level, and they reject `ThinkingConfigParamOfEnabled` too. Two equivalent requests work: leave `Thinking` unset, or send the adaptive union, `anthropic.ThinkingConfigParamUnion{OfAdaptive: &adaptive}`, where `adaptive` is an `anthropic.ThinkingConfigAdaptiveParam`. The unset form looks like this on Opus 5.6:

```go
params := anthropic.MessageNewParams{
    Model:     "claude-opus-5-6",
    MaxTokens: 16000,
    Messages: []anthropic.MessageParam{
        anthropic.NewUserMessage(anthropic.NewTextBlock(propertyNotes)),
    },
}
```

The boolean can be dropped for these three models. Reasoning depth is set with `Effort` under `OutputConfig`.